A developer setting up score tracking for a Claude-powered language-learning app likes tidy names. Looking at the default folder, he is tempted to rename `results.jsonl` to `scores.jsonl` and to call the `baseline/` folder `round0/`.

He should leave them alone. In the `/claude-api hillclimb` workflow, which improves an app round by round against a fixed eval, the report generator reads the `.claude/hillclimb/<flow>/` directory tree directly. The file names and field names of the default layout are therefore an exact contract. Files such as `_state.json`, `baseline/results.jsonl`, `baseline/summary.json` and `v1/change.patch` keep those spellings, and so do fields like `train_ids` and `test_ids`. His freedom is in location: the working directory can sit wherever suits the repository.